Four edits sit in the backlog of a live veterinary appointment-notes assistant: a new logo, an extra redirect URI, adjusted permissions, and updated client authentication. New clinics sign up every day, and the owner wants to know which edits would interrupt that.

For a live Linked billing app in the Claude Platform OAuth beta, the logo and the redirect URI would. Changing the name, logo, homepage, or redirect URIs starts a review by Anthropic and limits new connections to test users, the people on the app's **Test users** list, until Anthropic approves the change. If Anthropic rejects it, the limit stays. The permissions and client authentication edits don't start a review, so they can ship without that limit. One exception covers everything: if Anthropic invoices the organization for its API usage, no change starts a review.